Every outside dependency of a bike-share operator's finance pipeline gets a row in an integration catalog: release stage, version marker, and who can use it. A developer is adding the step that labels claude.ai projects by city and has three blank cells to fill.

That step uses the Admin API for project tags, which sets labels (a tag key and a value) that Claude Enterprise usage and cost reports group by. The row reads as follows:

- **Release stage:** beta
- **Beta header:** `ce-project-tags-2026-10-09`
- **Access:** eligible Claude Enterprise organizations only

In the Python SDK, the calls are under `client.beta`:

```python
import anthropic

client = anthropic.Anthropic()

project_tags = client.beta.organization.apps.projects.tags.retrieve(
    "claude_proj_01KGp4eZNug9ri4kE35RSppq"
)
print(project_tags.tags)
```

For a project with no tags, `tags` is `{}`.